Free data is preferred over paid measurement, and a labeled estimate is the fallback when the paid measurement is refused. A team optimizing Claude API spend therefore looks at historical records first, considers a run that costs real API money next, and turns to the code plus whatever bill figure the Console shows only if that run is declined. The number produced by any of these routes is the baseline cost per task, the cheapest honest figure available, and work continues even when it is only an estimate.